**Procurement, security reviews, and multi-organization setups for Claude for Teachers**

Procurement paperwork, a security review, or a setup that spans several organizations can come up when a US K-12 district adopts Claude for Teachers for its educators. If the district works with an Anthropic account team, it can bring any of these three topics to its contact on that team. Questions about the setup process can go to Claude Support, whether or not the district has an account team.